**Owner**, **Primary owner**, and a custom role with **Owner access** form the fullest level of access to the Security posture page in claude.ai. A member with any one of them can do all four things that roles govern there: see the page, attest on it, clear an attestation, and turn the page off and on. **Owner access** is a row on a custom role's **Admin permissions** tab.